# Code review: a script that counts organization-owned marketplaces

The submitted shell script is meant to count the plugin marketplaces that a Claude Enterprise organization owns, using List Plugin Marketplaces from the Plugins API in the Claude API. That API is not offered to Claude Platform (Claude Console) organizations or to organizations with HIPAA readiness enabled.

```bash
curl -X POST https://api.anthropic.com/v1/organizations/plugin_marketplaces \
    -H "Authorization: Bearer $ANTHROPIC_API_KEY" \
    -d '{}' | jq '[.data[] | select(.owner == "organization")] | length'
```

**Method and body.** This endpoint is called with GET and needs no request body, so remove `-X POST` and `-d '{}'`. A basic call also works from the plain URL with no query parameters, provided the key has an organization of its own.

**Missing header.** The script sends neither `anthropic-beta: ce-plugins-2026-09-01` nor `anthropic-version`. Skipping the beta header is fine because it is optional, but then `anthropic-version` is mandatory. Add `anthropic-version: 2026-10-21`.

**Owner comparison.** The `owner` field is an object, not a string. An organization-owned marketplace shows `"owner": {"type": "organization"}`, so the filter has to test `.owner.type`.

**Pagination.** Only the first page gets counted. When the response's `next_page` contains a token such as `page_MjAyNi0wOS0xNlQxNDowNTowOVo`, send it as the `page` query parameter of another request and add up the results.

The corrected first request:

```bash
curl https://api.anthropic.com/v1/organizations/plugin_marketplaces \
    -H 'anthropic-version: 2026-10-21' \
    -H "Authorization: Bearer $ANTHROPIC_API_KEY" \
    | jq '[.data[] | select(.owner.type == "organization")] | length'
```

Passing `owner_type=organization` would also restrict the list to the organization's marketplaces.